**Paraphrase and extra detail in a graded answer**

An answer that rewords the reference, or says more than it, can still be graded correct. One generated answer about evaluating sentiment analysis models added metrics such as response time and the percentage of non-toxic outputs, and it passed because the core message was intact. The test applied was whether the substance matched, with no contradiction and no critical omission. This was how the judge model, Claude 3.5 Sonnet, scored answers against reference answers in the recorded end-to-end evaluation of Anthropic's "Retrieval augmented generation" guide, published in the Claude Cookbook on July 2, 2024.